**Dropping an unused tool before a summary**

An agent on `claude-haiku-5-5` lists a tool it never called, and the developer wants it gone from the compaction request. If recent turns with thinking are being retained past the summary, that edit normally costs the thinking, because the system prompt and tool list must stay the same from the requests that generated it, through the compaction request, to later requests. Being unused is not sufficient for an exemption. In Claude API compaction (beta, `compact-2026-09-04`), the exempt tool is one that is both unreferenced and marked `defer_loading: true`.